`max_tokens` can run out before Claude writes the first word of its answer, because long thinking (Claude's reasoning ahead of the answer) is able to consume the whole limit in a Claude Messages API request. The field is `maxTokens` in PHP, `.maxTokens()` in Java and `MaxTokens` in both C# and Go. Two fixes apply: raise the limit, or lower effort, the setting for how readily and deeply Claude thinks. Resumable Messages, a beta feature, let Claude continue the same reasoning in another request.